The current Claude tokenizer, which determines how text is counted in tokens, was introduced with Claude Opus 4.7. Under it, 1M tokens corresponds to roughly 555k words, or about 2.5M Unicode characters. Models that came before Claude Opus 4.7 fit more text into the same count, about 750k words per 1M tokens. These figures are approximations, useful for sizing content against a 1M-token context window.